**I left the region blank in my Claude Platform on AWS workspace ARN because I assumed it was a global resource. Is that wrong? And which ID goes at the end?**

That's a mistake: the region field is never empty. It holds the region your workspace is bound to. The IAM resource type for the service is `workspace`, and its Amazon Resource Name (ARN) takes this form:

```text
arn:aws:aws-external-anthropic:{region}:{account-id}:workspace/{workspace-id}
```

For the last segment, use the tagged workspace ID, which starts with `wrkspc_`. You already have it if your requests work, since it is exactly the value you send in the `anthropic-workspace-id` header.